**Q: I thought bypass permissions mode meant Claude Code never prompts. I'm getting approval requests anyway, and my unattended job had a call denied. Why?**

That belief is out of date. Claude Code 2.1.326 (November 16, 2026) changed some tool calls in bypass permissions mode to ask for approval. Where no one can be asked, those calls are denied, which fits what happened to your unattended job.

The PowerShell tool changed along similar lines in that release. It began asking about some more commands even in bypass permissions mode, and it began refusing some of them. Both changes cover only some calls and commands, but bypass permissions mode can't be relied on to let everything through.